An engineer at a tutoring startup is retiring the Amazon S3 bucket that Anthropic wrote to for the company's student-facing app. Her fallback, if she can't disconnect it cleanly, is to remove the bucket's IAM roles and move on.

The disconnecting step is deleting the storage destination, Anthropic's record of a bucket used as customer-owned storage for Enterprise Frontier Safeguards (EFS, in beta). Not every organization can do that:

- **Claude Platform on AWS:** after a workspace has used a storage destination, it can't be deleted.
- **Claude Platform:** a destination for an S3 bucket can be deleted only when Anthropic's records show that the organization uses Claude for internal tools alone.

Unless the startup's record meets that condition, the delete isn't available to her. Removing the roles shouldn't come next. An organization that can't delete its destination should talk to its Anthropic account team before it takes away Anthropic's access.